**Our expansion tracker has a lot of items, and I'm dreading being quizzed on every single one. Does `expansion-update` walk through them one at a time?**

It doesn't. The `expansion-update` skill in the employment-legal plugin of Anthropic's claude-for-legal repository tells Claude to ask for updates in a single prompt and not to ask about each item individually. The prompt opens with "Which items have moved since we last looked? Tell me what's changed" and offers sample answers such as "EOR decision made — going with Deel", "outside counsel engaged — call scheduled for Thursday" and "PE analysis still open, waiting on tax".

You answer once, describing whatever has moved on the international expansion project since the last session. The same reply can also add new items to the tracker or change due dates.